**Worked example: reading the Contextual BM25 hybrid search results**

Contextual BM25 hybrid search, in the Claude Cookbook guide "Enhancing RAG with contextual retrieval" (September 13, 2024), joins contextual embeddings with Elasticsearch BM25. The guide ran it on 248 queries over a set of codebases and printed these numbers:

| Metric | Pass rate | Semantic share | BM25 share |
|---|---|---|---|
| Pass@5 | 88.86% | 54.6% | 45.4% |
| Pass@10 | 92.31% | 57.6% | 42.4% |
| Pass@20 | 95.23% | 60.8% | 39.2% |

To see what the pass rate means, take an imaginary query with two golden chunks, the chunks labeled as correct answers. If only one of them appears among the top k results, the query scores 1/2, or 0.5. A chunk is "found" only when the retrieved chunk's `original_content`, after stripping, is identical to the stripped golden content, so a passage that merely resembles it earns nothing. Add the scores of all queries, divide by the total query count, and multiply by 100 to get Pass@k. Four imaginary queries scoring 1, 1, 0.5 and 0 would give 2.5 / 4 × 100 = 62.5%.

The last two columns say which method supplied the returned chunks. A chunk found by one method alone credits that method with 1, and a chunk found by both credits each with 0.5. Semantic search held the larger share at every cutoff, and that share rose from 54.6% at k=5 to 60.8% at k=20.

Anyone quoting the Pass@10 figure should know about a mismatch. The guide's prose gave 93.21% for hybrid Pass@10, while the evaluation output it printed showed 92.31%.